**Adding a Claude Code plugin marketplace from AWS CodeCommit or a similar host**

Some git hosts, AWS CodeCommit among them, issue clone URLs that have no `.git` ending. The `claude plugin marketplace add` command isn't the route for these hosts, since it fetches an HTTP or HTTPS URL outside its recognized git forms as a `marketplace.json`. Declare the marketplace as a git entry in the `extraKnownMarketplaces` setting instead. A git entry there gets cloned by Claude Code regardless of whether the URL has the suffix.